Capturing a participant's raw video only while that video is on requires reacting to status changes per user. The Zoom plugin's Raw Video Capture example for the Zoom Video SDK does so by calling `user->GetVideoPipe()->getVideoStatus()` and checking `status.isOn`. A true value leads to `StartCapture(user)`, provided the user is not already being captured, and a false value leads to `StopCapture(user)`. This logic lives in an `IZoomVideoSDKDelegate` subclass, inside this callback:

```cpp
void onUserVideoStatusChanged(IZoomVideoSDKVideoHelper* helper,
                               IVideoSDKVector<IZoomVideoSDKUser*>* userList) override
```